**Skill text turning up in the logs**

Rafael maintains the logging backend at an architecture firm. While browsing entries from Claude Desktop on third-party (3P), he notices lines lifted from a designer's skill file. This puzzles him, because he had left content capture off.

The text comes from skill scanning, which has a Claude model review skills and plugins that users add. Each scan record identifies the user and carries the name of the skill or plugin, the result, and the model's summary when one exists. That summary can quote the skill or plugin, and Claude Desktop sends it whether content capture is on or off.

Rafael only wants names and verdicts stored. The fix sits in the OpenTelemetry collector rather than in content capture: he configures the collector to drop the `scan_summary` attribute, which keeps the summary out of his backend.